`setting_sources=[]` on `ClaudeAgentOptions` keeps a Python Claude Agent SDK run off the machine's filesystem settings. A scheduled review then behaves the same on your laptop and on the box that runs the cron job. When `cwd` is the repository under review, the empty list also excludes that repository's `.claude/settings.json` and `CLAUDE.md`, so a repository you don't control cannot configure its own reviewer.

```python
from pathlib import Path
from claude_agent_sdk import ClaudeAgentOptions

repo = Path("demo_repo").resolve()
options = ClaudeAgentOptions(cwd=str(repo), setting_sources=[])
```